Tomás is a computer science student with a semester project: an app that runs inside Zoom meetings. Zoom publishes several example projects, and he doesn't know which to study first.

The zoom-apps-sdk skill in the partner-built Zoom plugin for Claude sets out a three-step learning path through Zoom's sample repositories.

1. Tomás starts with `zoomapps-sample-js`, which the skill describes as the simplest and most up-to-date. It is a Hello World app in vanilla JavaScript.
2. He moves on to `zoomapps-advancedsample-react`, the comprehensive sample. It covers In-Client OAuth (authorization with no browser redirect), Guest Mode (unauthenticated, authenticated and authorized states) and Collaborate (shared state across participants).
3. He then picks a specialized sample by the feature he needs: Layers, Serverless or Camera Mode.

For step three, the skill marks the Layers sample (`zoomapps-customlayout-js`) and the Serverless sample (`zoomapps-serverless-vuejs`) as stale.